Whenever her company publishes an announcement, a communications coordinator messages colleagues one by one, asking them to like or share it. She would prefer to arrange that activity in advance so that it happens when the post appears.

The Ordinal connector for Claude calls this team engagement. Working inside a user's workspace on the Ordinal social media platform, Claude can schedule likes, comments and reposts from teammates' profiles when a post goes live. The coordinator can ask Claude to set these up for the announcement in a workspace that she already has access to in Ordinal.

The connector lists two tools named for engagements:

```
ordinal_list_engagements
ordinal_manage_engagements
```